Mateo uses Claude Code in VS Code with the new look. After an update, the indicator showing how much context his conversation has used appears as soon as Claude answers once. He liked it better before, when it stayed out of sight early in a conversation.

Claude Code 2.1.361 (January 6, 2027) changed the context usage indicator in the new look of VS Code to show from the first reply. The previous behavior is still available through a setting: Mateo sets `claudeCode.contextUsageThreshold` to 50.

A teammate who wants to watch context usage from the beginning of each conversation needs to change nothing on that version. The change was reported for the new look in VS Code only.